An idle project in Claude Code Projects (public beta) uses your plan only when something wakes it. A project is one conversation where Claude coordinates tasks as threads. Things that can wake it include a scheduled task, a pull request that a thread is watching, and a thread that is waiting on a usage limit.